**A Node script that can't reach a site that is already allowed**

Anika, a data journalist on Linux, has Claude Code run a Node script that downloads public statistics with `fetch`. The host is allowed in her sandbox, which limits the network access of Claude's commands, yet the script fails to connect.

Claude Code 2.1.352 (December 17, 2026) improved this case for Node's `fetch` and `https` in the macOS and Linux sandbox. When they can't reach an allowed host, Claude is told to retry with `NODE_USE_ENV_PROXY=1`. For her script, the retry would look like this:

```
NODE_USE_ENV_PROXY=1 node download.js
```

In the same release, sandbox auto-allow began accepting that variable. If Anika does not see the retry, she can run `claude --version` to check whether she is on 2.1.352 or later.